To narrow down a join timeout or browser restriction error in the Zoom Meeting SDK for web, five pieces of information are worth collecting. Two concern the network: whether a corporate proxy, VPN or firewall is in the path, and whether the failure also happens on a clean network like a mobile hotspot. Two concern the user's setup: the browser plus OS, and any enabled ad blockers or privacy tools. The last is the SDK view, either Client View or Component View. The Zoom plugin for Claude lists these questions in its reference "Web: Joining Meeting Timeout / Browser Restriction".